**Consistency across repeated runs: where does it live?**

*My eval runs each case several times against a Claude-powered app. I care how often those repeats agree, but that number doesn't belong to any one result row. Is a paragraph describing it fine?*

A paragraph alone falls short. Agreement between reps (repeated runs of a case) is an aggregate, like any figure calculated across cases instead of per row, and eval hill-climbing still requires deciding metrics to be on the record. Write a table in `metrics.md` that compares the variants on that metric. The full report viewer renders the table, so anyone reviewing the flow sees the actual comparison rather than your characterization of it.